The user management example doc in the Zoom plugin's rest-api skill, published in Anthropic's knowledge-work-plugins GitHub repository, warns about searching for Zoom users by name. According to the doc, "Search by first name" is not always supported as a direct filter in the Zoom REST API. It adds that a developer may need to page through the users and filter them client-side.